**Recipe: getting a single parcel-tracking call from Claude Opus 5.5 in Python**

Claude Opus 5.5 answers a forced `tool_choice` with a 400 reading `tool_choice: type "tool" and "any" are not supported for this model.` When the tool has to run, rebuild the behavior from four parts. (If it only existed to extract JSON, use structured outputs, `output_config.format`.)

1. Send `auto`, and say in the prompt which tool you expect.
2. Add `disable_parallel_tool_use` so that no response holds more than one call.
3. Mark the tool `strict: true` for schema-valid arguments when `stop_reason` is `tool_use`.
4. Check for the call and retry, since `auto` lets Claude answer without one.

```python
tool = {
    "name": "track_parcel",
    "description": "Call this when the user asks where a parcel is",
    "strict": True,
    "input_schema": {
        "type": "object",
        "properties": {
            "code": {"type": "string", "description": "Tracking code"}
        },
        "required": ["code"],
    },
}

for attempt in range(3):
    with client.messages.stream(
        model=MODEL,  # Claude Opus 5.5
        max_tokens=1024,
        tools=[tool],
        tool_choice={"type": "auto", "disable_parallel_tool_use": True},
        messages=messages,  # includes "Use the track_parcel tool to answer"
    ) as stream:
        message = stream.get_final_message()
    if message.stop_reason in ("tool_use", "refusal"):
        break
```

Run the tool only if `stop_reason` is `tool_use`; a `refusal` ends the attempt. A stop on `max_tokens` calls for a higher limit before retrying, which this short loop omits.

Two older patterns do not carry over. "Exactly one call" depended on combining the flag with `any` or `tool`; here the flag promises at most one, and the loop supplies the rest. Likewise, `any` plus `strict: true` is for models that support forced tool use.